**What's `/v1/environments` for in Claude Managed Agents?**

It is the endpoint for Environments. An Environment in Claude Managed Agents is a template that defines the configuration for container provisioning. A container is the isolated compute instance where an agent's tools execute, such as bash commands, file operations and code, and the environment describes how those containers get set up. Keep it separate from the agent object at `/v1/agents`, which covers the model, system prompt, tools, MCP servers and skills. The two meet in a session: when you start one at `/v1/sessions`, it references a pre-created agent by ID together with an environment. Environments have an endpoint, while containers do not have one of their own.